An operations engineer, Mei, finds that one item attached to an agent session no longer belongs there. She has its ID and wants to look at it once before taking it out.

The Claude API beta gives her two endpoints for this, both addressed to a single session resource, meaning one GitHub repository, file or memory store on a session. Get Session Resource retrieves it, and Delete Session Resource removes it:

```
GET    /v1/sessions/{session_id}/resources/{resource_id}
DELETE /v1/sessions/{session_id}/resources/{resource_id}
```

Both calls need two identifiers in the path: `{session_id}` for the session and `{resource_id}` for the resource within it. Mei sends the GET first and reads the requested resource. She then keeps the URL as it is and switches the method to DELETE to remove that resource.